**Q: To re-summarize, I plan to strip the old summary out and compact what's left. Right approach?**

Leave it in. Repeating on-demand compaction on the Claude API (beta `compact-2026-09-04`) means sending a request whose `messages` begin with the current `compaction` block, plus this field:

```json
"compaction": {"type": "summarize"}
```

When the new block comes back, it replaces the old one. Drop exactly the messages you sent, old block included, place the newest block first, and use only that one from then on, because two `compaction` blocks in one request return a 400.

Check your shared request builder too: `compaction` and `context_management` must not appear in the same request, so omit `context_management` from the compaction call.